**Q: What are the main constraints I should know about before building on Zoom Mail?**

The Zoom Mail reference (`zmail-sdk.md`) in the `zoom-apps-sdk` skill of the partner-built Zoom plugin, kept in the anthropics/knowledge-work-plugins repository, names four limitations. First comes the account requirement: you need Zoom Workplace Pro or higher, with Zoom Mail. Second is the email format: messages must be RFC 2822 compliant and base64 encoded. The third is plugin context, since the mail features of the Zoom Apps SDK work only in the Mail tab. Last, any HTML placed in the mail editor must comply with Tiptap specifications. The email format rule concerns the Zoom Mail REST API, while the plugin context and editor HTML rules concern mail plugins built with the Zoom Apps SDK.